**Private GitHub plugin sources in a synced marketplace**

Private GitHub plugin sources are allowed in a synced Claude organization marketplace (Team and Enterprise plans) under set conditions. On github.com, a private plugin source must have the same owner as the marketplace repository, and organization sync fetches it through the Claude GitHub App. If that owner is a personal GitHub account and the marketplace was added on or after December 10, 2026, the plugin source must also be in the marketplace repository itself. On the organization's GitHub Enterprise host, the repository needs the organization's GitHub Enterprise App installed.